Dmitri looks after developer tooling at a logistics company. His engineers use Claude Code, and he keeps a spreadsheet of who has which in-house add-on and which version. It is out of date within days, because the information really lives on each person's laptop.

What fits his team is a private plugin marketplace. In Claude Code, a plugin is one installable bundle of skills, subagents, hooks and MCP server configs, and a marketplace is a shared source that plugins resolve through. For a team, adding a private one once is the better approach:

```
/plugin marketplace add your-org/claude-plugins
```

The name is the team's own choice. After the marketplace is added, every later install resolves through it, which puts discovery, version tracking and updates in one central place. Marketplaces should be added only from sources that the team truly trusts.